For the championship round, a pub-quiz generator wants Claude working at its highest intensity, and for warm-up questions a lighter setting will do. Before wiring this in, the developer needs to know whether the chosen model accepts the top setting at all.

The setting is effort, and the Claude Models API reports support for each level separately. Whether a model accepts `effort: max` appears at `capabilities.effort.max.supported`. The levels `low`, `medium` and `high` are checked the same way under `capabilities.effort`. Using the Python SDK:

```python
m = client.models.retrieve("claude-opus-4-8")
if caps := m.capabilities:
    top = caps.effort.max.supported
    light = caps.effort.low.supported
    middle = caps.effort.medium.supported
    strong = caps.effort.high.supported
```

The `if` guard covers the case where `capabilities` is `None`. In the record for Claude Opus 4.8, both `low` and `max` show `"supported": true`.